Tomás typed "make me a wedding spreadsheet" and got something that did not match his plans. He already has vendor quotes in his notes, and what he cares about is which deposits are still unpaid.

He is in the right place: Claude Sheets, the spreadsheet built into Claude and available in beta on Pro, Max, Ultra, Team, and Enterprise plans, builds budgets and trackers on request. The request is what needs work. Better results come from saying what the sheet is for and what should be tracked, and from giving Claude any numbers already on hand so the sheet is built from real data.

A stronger prompt would be: "Build a sheet to manage payments for our wedding. Track vendor, quoted price, deposit paid, and balance due. Here are my quotes: venue 8,000, catering 5,200, photographer 2,400."